**Q: Sending a local file to a connector isn't working for me in Claude Code. What does my setup need?**

File transfers to claude.ai connectors are in beta. Check these on your side:

* **Session:** it must be interactive and local, started in the terminal or VS Code.
* **Version:** Claude Code v2.1.333 or later.
* **Settings:** feature-flag fetching on, Code Mode off, and `ANTHROPIC_BASE_URL` not set to a custom value.

If all of that holds, look at the other conditions: the connector has to be one added in claude.ai from the Anthropic Directory, the file can be at most 499 MiB, and Team and Enterprise plans need an Owner to enable **File uploads to connectors**.